**The "Apply unified HIPAA configuration" button is grayed out for me. I'm an Owner. What gives?**

Being an Owner isn't enough, because only the Primary Owner of a Claude Enterprise organization can apply the unified HIPAA configuration. When the button in Organization settings > Data and privacy is grayed out, check two things: that you're signed in as the Primary Owner, and that your email address is verified.

Should it stay grayed out after both checks, follow the message shown next to the button, or contact your account team if you have one.